**Does redaction require an admin?**

*Redacting an old memory version sounds like an admin-level action. On Claude Models on Google Cloud (Anthropic managed), do I have to ask for `roles/claude.admin`?*

You don't. Redaction is authorized by the IAM permission `memoryStores.update`, and both `roles/claude.user` and `roles/claude.admin` include it. The route is:

```
POST /v1/memory_stores/{memory_store_id}/memory_versions/{memory_version_id}/redact
```

There's no dedicated redact permission, and `memoryStores.delete` isn't the one checked either. The same `memoryStores.update` that lets someone create, change or delete a memory also lets them redact a version. The predefined role that falls short is `roles/claude.viewer`: it can read version history through `memoryStores.get`, but a redact request from a Viewer returns an HTTP 403 error.